**A spreadsheet cleaner with a "step back" branch**

A small charity's agent, built on Claude Sonnet 4, edits donor CSV files and runs scripts to total them. Its tool handler includes a branch that reverts the last change when Claude asks. The developer is preparing it for Claude Sonnet 5.6.

Both tools need attention. Claude Sonnet 5.6 accepts a single version of the text editor tool, `text_editor_20250728`, and the tool must be named `str_replace_based_edit_tool`. The revert branch, which was written for the `undo_edit` command, should be removed. Because the agent also uses code execution for its scripts, that tool gets upgraded to `code_execution_20260521`; an agent without code execution skips that part.

These updates belong to the migration from Claude Sonnet 4, whose steps also cover earlier Sonnet models such as Claude Sonnet 3.7.